**There are a lot of Claude Managed Agents tutorial notebooks. Do I have to go through them in order, and which one should I open first?**

The guided tutorials in the Claude Managed Agents cookbooks have no strict reading order. A good entry point is `CMA_iterate_fix_failing_tests.ipynb`, because it introduces every API shape that the other tutorials build on. It covers agents, environments and sessions, file mounts and the streaming event loop while getting a buggy package's tests to pass. As a group, the guided tutorials teach the Managed Agents API surface end to end through realistic workflows. They are in the `managed_agents` folder of the anthropics/claude-cookbooks repository.